**How the web search tool constrains `search_result` citations**

Enabling the web search tool, which lets Claude read current web content with cited sources, adds a condition for any `search_result` blocks in the same Claude API request. Those blocks, which carry your own content with a source and title, must all have citations enabled. Leaving citations disabled, which is the default for search results, is not an option in that request. Each block needs this field:

```json
"citations": { "enabled": true }
```